The helpdesk tool at a nonprofit shows only "Forbidden" when staff try to clear Claude's data for an old Slack channel. Ngozi, who maintains the tool, keeps receiving screenshots that tell her nothing about the cause.

Her tool calls the Claude API's beta Remove Slack Channel endpoint for Claude Tag (`DELETE /v1/organizations/claude_tag/slack_channels/{id}`), and the status alone hides which refusal occurred. Four different codes arrive with HTTP 403, each as the value of `error.details.error_code` in the response body:

- `api_key_scope_missing`
- `claude_tag_writes_not_enabled`
- `compliance_configuration_restricted`
- `organization_level_scoped_api_key_required`

Ngozi changes the tool to read that field and display the code beside the status. She keeps a fallback branch as well, because the endpoint, like any method, can also return the general HTTP errors.